A graduate student filling in his first trial protocol has written a tidy paragraph summarizing how the study is set up, and he has pasted it straight under the chapter heading. His advisor marks it as misplaced.

The advisor is following the NIH/FDA clinical protocol template from the anthropics/healthcare clinical-trial-protocol skill. Under the heading of Section 4, Study Design, the template instructs: "No text is to be entered in this section; rather it should be included under the relevant subheadings below."

The student splits his paragraph among those subheadings. The description of the trial goes under 4.1 Overall Design, the reasons for the control and design go under 4.2 Scientific Rationale for Study Design, and the reasoning about route and dosing goes under 4.3 Justification for Dose. The Study Design heading itself stays empty, and he deletes the italic instruction, as the template directs for instruction text.